**A skill is missing from the `/` menu in Claude Code**

When a skill or custom command fails to appear in the Claude Code `/` menu, or the menu omits the `name` set in a skill's frontmatter, inspect the name itself. Look for angle brackets (`<` or `>`), leading, trailing or doubled spaces, and no-break spaces. Also look for zero-width spaces, control characters, text-direction characters, and private-use or unassigned characters such as glyphs taken from an icon font. Characters like these cause Claude Code to refuse a command name or a frontmatter `name`. The only blank that passes is a single plain space between words.